**Structured outputs on Claude Platform: the concepts**

A program that parses a model's answer is fragile: if a single field is absent, the step that follows can fail. Structured outputs address this by making Claude's responses conform to a schema that the developer supplies, so code can parse them.

The name covers two features. JSON outputs, configured with the `output_config.format` request field, set the format of Claude's response. Strict tool use, enabled by putting `strict: true` on a tool, guarantees schema validation on tool names and tool inputs.

JSON outputs begin with a description of the desired structure, written either as a JSON schema or as a type in the developer's programming language. The description travels with the request. Claude then answers with JSON that follows it, and the JSON arrives in the text content block of the response. To get a name and an email address from a sales email, for instance, a developer describes those two fields and receives JSON containing them.

The response schema has a defined scope. It governs Claude's direct output only. Tool calls, tool results and thinking fall outside it, which means Claude can reason freely in its thinking and still deliver a structured final response.

Conformance has rare exceptions, in which a response does not match the schema. On models later than Claude 5.5, a stop reason can signal that this has happened.